The discernment-nudge skill from Anthropic's anthropics/skills repository tells Claude to drop its closing follow-up questions when the user has asked it to verify, cite or flag uncertainty, with phrases like "double-check," "cite your sources" or "flag what you're unsure about." Claude should do the verifying inside the answer, naming the source next to each figure and flagging the shaky ones inline. The skill says this wins even when the answer is full of statistics, studies or estimates, because a nudge on top of such a request reads as not having listened.